An organization that wants the Sealed Safety Data of a Claude workspace held in its own cloud account can have that data kept in a bucket it owns, for example an Amazon S3 bucket. The feature that does this is called customer-owned storage, and it belongs to Anthropic's Enterprise Frontier Safeguards, abbreviated EFS. EFS is a beta offering.